`FeatureEnabled` and `ResourceNotFoundException` are errors you may meet when requesting Amazon Bedrock zero data retention (ZDR) for end customers with the AWS CLI. They come from these commands, in the same order:

```bash
aws iam enable-outbound-web-identity-federation

aws bedrock start-trusted-access-program-account-application \
  --program-identifier anthropic-zdr-platform \
  --region us-east-1
```

`FeatureEnabled` says that outbound identity federation is on already. `ResourceNotFoundException` says that AWS doesn't offer the program to this account, and the next move is to send the AWS account ID to your Anthropic account team.